**Q: I post a lot of those swipe-through, multi-slide posts. I figured the Instagram Insights – Automations.app plugin for Claude just counts how many people saw them. Is that all it does?**

No, it looks at more than reach. Those posts are carousels, and the Instagram Insights – Automations.app plugin has a dedicated skill for them called instagram-carousel-performance. The Claude marketplace listing says that the skill evaluates four things about Instagram carousels: reach, saves, shares and creative structure. Reach is therefore one of the measures, alongside how often carousels are saved and shared and how they are put together. Like the plugin's other skills, instagram-carousel-performance is read-only and works from authorized exports or data already available in your host.